An engineering manager at a podcast production company is scoping a tool that sits in on Zoom interviews and saves the audio for her editors. Before handing the planning to Claude, she wants to know how much of the design the Zoom plugin's bot skill addresses.

The `/build-zoom-bot` skill, part of the partner-built Zoom plugin in Anthropic's `anthropics/knowledge-work-plugins` repository, covers five areas:

- Bot architecture
- Meeting join strategy
- Real-time media and transcript handling
- Backend orchestration
- Storage, post-processing, and event flow design

Her project touches most of the list. How the tool gets into an interview is meeting join strategy. Handling the audio during the call is real-time media handling. Keeping the files and preparing them for editors belongs to storage and post-processing. She can use the five areas as headings for her scoping document and run `/build-zoom-bot` to work through them.